The Tavily plugin for Claude Code has skills that work on whole websites. Its crawling can go through an entire website and save it into local markdown files, and semantic content filtering, which filters content by meaning, is available for crawls. A separate skill, called map, discovers all the URLs on a site. An example prompt for the crawl is "crawl the docs at docs.example.com and save them locally".